A user may ask about releases in TestDino without saying which project they mean, which leaves the `projectId` unknown. Before listing, fetching, creating or updating any release, Claude is then directed to find the project identifier. TestDino's README says the response to a health check should report the `projectId` values a user can work with. For this case, step 1 of the preferred flow in the `testdino-releases` skill, from the TestDino plugin in anthropics/claude-plugins-community, reads: "Call `health` if `projectId` is not known."